**`BetaBrowserCloseTabToolUseBlock` and `BetaBrowserDoubleClickToolUseBlock`**

These are browser tool use blocks in the Claude platform's beta Messages API. They share one layout:

```
type: "tool_use"
id: string            (pattern: ^[a-zA-Z0-9_-]+$)
input
name
toolset_name: "browser"
caller: optional BetaToolUseCaller
```

The `name` is `"close_tab"` in the first block and `"double_click"` in the second. The `input` is a `BetaBrowserCloseTabInput` or a `BetaBrowserDoubleClickInput` respectively.